**How to check Blueprint and C++ code against the Zoom plugin's Unreal guardrails**

An Unreal project can reach the Zoom Meeting SDK wrapper through Blueprint nodes or through C++ functions. The partner-built Zoom plugin for Claude, in the anthropics/knowledge-work-plugins repository, gives three guardrails for this in its Unreal join/start pattern under the heading "Blueprint/C++ Guardrails". They can be applied as three checks.

1. **Confirm availability.** For each Blueprint node or C++ function that the design relies on, confirm that it exists in the wrapper mode the project has selected. The check is made against the chosen mode specifically.

2. **Compare modified methods with the native docs.** Where a wrapper method has been modified, verify how its inputs and outputs differ from what the native documentation describes. The condition for this check is that the method is a modified one, and both sides of the call, input and output, are covered.

3. **Keep shared validation in a thin C++ adapter when nodes diverge.** If Blueprint nodes diverge, the pattern recommends keeping a small C++ adapter layer that holds the validation logic they share. The recommendation is conditional on that divergence, and the adapter is meant to stay thin.

Each check has a different trigger. The first applies to any node or function in use, the second to wrapper methods that have been modified, and the third to cases where Blueprint nodes diverge.